**Comments that Claude skips while watching a pull request**

Claude doesn't read every comment while it tends a pull request in a Claude Code watch, the follow-up work begun by `/ship` or `/steward`. For a bot, or for a reviewer in a private repository on bitbucket.org or Azure DevOps, you add the bot or reviewer so that Claude reads what they write. For a comment that was passed over, follow the link that Claude Code gives, and pass along any change you agree with in a message to Claude. The notice looks like `1 comment not read (no write access, or a bot that you haven't named)`.